Tomás is building a migration tool in which a main agent reasons carefully about database schemas and hands file searches to a helper. He wants the main agent to think deeply and the helper to stay quick, and he had planned to run two separate programs to get that.

With the Claude Agent SDK (Python or TypeScript), one program is enough, because `effort`, the option that controls how much reasoning Claude applies, can be set in two places. The top-level `query()` options set it for the whole session, so Tomás puts `"high"` there. The helper is a subagent, and the `effort` field on its `AgentDefinition` overrides the session level, so he gives it `"low"`.

If he leaves `effort` unset, Claude Code resolves the level itself. Not every model supports the parameter.